**The `claude-code` and `claude-code@latest` Homebrew casks**

Homebrew distributes Claude Code through two casks: `claude-code` is the stable cask and `claude-code@latest` is the latest cask. Uninstalling a Homebrew installation means removing whichever of the two was installed, so the cask name in the command has to match the original choice.

For the stable cask:

```bash
brew uninstall --cask claude-code
```

For the latest cask:

```bash
brew uninstall --cask claude-code@latest
```